HIPAA and FERPA data-handling restrictions are the thing to check when Claude API spans arrive without prompts or responses from an OpenTelemetry destination set to **Full content**. A destination is the OTLP endpoint that receives the spans, and **Full content** is one of its content modes. If your organization has either restriction with Anthropic, it might be the reason that the content is absent. HIPAA organizations can export metadata.